Claude Models on Google Cloud (Anthropic managed) and Claude Platform on AWS handle authentication for the Usage and Cost Analytics API differently from other setups. Requests for token usage and cost data made on these two platforms use the platform's own credentials. The usual options for this beta API, an Admin API credential for a Claude Console organization or a `read:analytics` key for a Claude Enterprise organization, are replaced there.